When Henrik's startup had three people, everyone using AI separately caused little trouble, since they sat at one table and talked constantly. Now the company is hiring quickly, and the AI agents people rely on seem to miss things that half the team already knows.

Claude Academy's course "Building effective human-agent teams" links this symptom to growth. In single-player AI, each person uses AI alone and context can become siloed. The faster a team grows, the larger the effect that siloed context can have on agent performance. A habit that was tolerable at three people can therefore cost more during a hiring push.

The course's answer is multiplayer AI, where humans and agents work with shared context in a shared space. Its lesson "Why multiplayer AI matters" includes an interactive exercise where Henrik can drag the team size, switch how the team uses AI, and watch what gets duplicated.